At a third-party administrator, a backend programmer points out that claims can only be reached through a service his team built in-house, and that it returns results a page at a time. He asks what he needs to hand over.

The LOAD-CLAIMS guide of the fraud-detection skill in anthropics/healthcare lists three things for an internal API: the endpoint, the authentication and one example request. With those, Claude writes a script for that payer:

```
ingest/<payer>/fetch.js
```

The script paginates through the results and writes them out as ndjson, a format with one JSON record per line. From that point the guide has Claude treat the output as a flat file. The API is only the way of getting the records out, and the usual mapping and conversion into the skill's canonical schema follow.